The page https://developer.kiteworks.com/mcp-landing-page.htm is where to go for documentation on connecting an AI assistant to a Kiteworks instance over the Model Context Protocol (MCP). It documents the Kiteworks MCP Server, and the Claude marketplace listing for that plugin points readers to it through a link labeled Documentation.